A finance director has two minutes before a meeting and wants the overall picture of how far the books are from the blockchain, plus certainty about which day the numbers describe.

The top of the dashboard produced by the tres-recon-gaps skill, part of the TRES Finance plugin for Claude Code, covers both. The HTML file uses a dark financial dashboard aesthetic, and its sticky header shows the target date along with a refresh timestamp badge, so the date stays visible while scrolling.

Five summary metric cards give the totals: net fiat gap, positive gap count, negative gap count, asset group count and pending transaction count. A positive gap means the ledger holds more than on-chain and a negative gap means it holds less, so the two counts split the mismatches by direction.